**Getting a short summary above a nonconformance report**

A plant that wants the finding, its impact and the next steps stated briefly at the top can have that without losing detail: the complete document follows underneath with every required field intact, and nothing is moved out of it. The preference is set to `summary-first`; the alternative is `full`, which also applies when no preference is recorded. Claude for Manufacturing's `ncr-writeup` skill reads this choice from the **Report depth** line of the `## Plant context` block.